An in-house M&A counsel named Devraj asked for a grid of fields across a target company's contracts. Partway through the run, one agreement's MAC clause turns out to reference a specific earnings target. His grid was built to collect values, and he wants to know what becomes of a discovery like this.

The `tabular-review` skill in the corporate-legal plugin (part of Anthropic's claude-for-legal repository) gives Claude an instruction for this case. When an extraction reveals an issue, Claude should note the issue and suggest running `diligence-issue-extraction` on that document. The skill's own examples of such issues are a MAC clause that references a specific earnings target and a poison pill.

The two skills divide the work: `tabular-review` pulls data points, and `diligence-issue-extraction` finds issues. Devraj should expect a note about the clause and a suggestion to run the second skill on that agreement.